**Q: In an email-agent demo listener, can I pass just the changed field to `uiState.set`? And what about the first run, when nothing has been saved yet?**

Save the whole object instead. The UI State and Components Specification of the email-agent demo (anthropics/claude-agent-sdk-demos) has a TypeScript listener update persistent UI state by read-modify-write. It reads the state, falls back to an initial object when `get` returns `null`, changes it, and writes everything back:

```typescript
const stateId = 'financial_dashboard';

let state = await context.uiState.get<FinancialDashboardState>(stateId);
if (!state) {
  state = { expenses: [], income: [], categories: {}, monthlyTotals: {} };
}

state.expenses.push(item);

await context.uiState.set(stateId, state);
```

The `null` check covers your first run. `context` is the `ListenerContext` passed to the handler, `FinancialDashboardState` is the state's type, and `item` is the new record.